The account-only systems rules of Anthropic's Claude for Financial Advisors plugin cover the case where a name search finds an unconfirmed account with a tie to the household, such as one where a household member holds a power of attorney. Claude is told to mention that account in its reply to the advisor, give the person's role, and ask whether the account belongs in this review. Only if the advisor says it does will it join the confirmed set, the accounts treated as the household's.